Someone whose project is stuck on claude.ai/design, the standalone Claude Design site, with no file at fault, has several causes to check. A project with nothing made in it never moves to Claude. A move may be in progress already, so let it finish and look for the project in Claude before trying again. Pro and Max users fix their own billing; Team and Enterprise members ask an owner. Owners are also the people to ask when Artifacts, Design or Design systems are turned off or absent from a role. The fallback for saving the project's files is the "Download project" button.